Which column should be the primary key? A developer designing the schema for an architecture firm's Claude usage portal has an organizations table and is tempted to key it on `name`, with a hand-written mapping to chats and projects.

In the Compliance API, the `uuid` returned by List organizations (`GET /v1/compliance/organizations`) is the canonical identifier for downstream lookups. It appears unchanged in two other places:

- It is the `{org_uuid}` path parameter on per-organization endpoints, as in `/v1/compliance/organizations/91012d09-e48b-438e-a489-1bebfd8fa6f9/users`.
- It is the `organization_uuid` field on Activity Feed, chat, project, and session records.

The portal can therefore key the table on `uuid` and join it directly to `organization_uuid`, with no mapping or conversion. The similarly named `organization_id` on Activity Feed, chat, and project records is the `org_`-prefixed form, and it is deprecated on chat and project records.